**Q: Why would an MCP server eval question need dozens of tool calls? Seems excessive.**

Anthropic's MCP Server Evaluation Guide, in the mcp-builder skill, gives two reasons for allowing questions that take dozens of tool calls. Such questions challenge LLMs with limited context, and they encourage the MCP server's tools to reduce the amount of information they return. The guide pairs this with a realism rule: questions should mostly reflect real human use cases, meaning the kinds of information retrieval tasks that humans assisted by an LLM would care about. The word is "mostly", so not every question has to mirror such a task, and dozens of calls are permitted rather than required.